`tools` and `mcp_servers` have separate caps on a Claude Managed Agents agent. `tools` takes up to 256 entries drawn from three kinds: the pre-built Claude Agent tools (`agent_toolset_20260401`), MCP tools (`mcp_toolset`) and custom client-side tools. `mcp_servers` takes up to 20 connections to standardized third-party capabilities such as GitHub or Asana, and each connection needs a unique name. Both arrays are optional in `agents.create()`.